**`BetaManagedAgentsAlwaysAllowPolicy` and `BetaManagedAgentsTextBlock` construction in Java**

`BetaManagedAgentsAlwaysAllowPolicy` has no required field left in Claude Java SDK v3 (API version `2026-10-21`), because the builder now fills in its one-value `type`. It loses `of(type)`. `BetaManagedAgentsTextBlock` keeps one required field, so it gains an `of` factory that takes that field, and its builder needs no `.type(...)` call.

```java
BetaManagedAgentsAlwaysAllowPolicy policy =
    BetaManagedAgentsAlwaysAllowPolicy.builder().build();

BetaManagedAgentsTextBlock a = BetaManagedAgentsTextBlock.of("Hello Claude!");
BetaManagedAgentsTextBlock b = BetaManagedAgentsTextBlock.builder()
    .text("Hello Claude!")
    .build();
```